**Q: My instinct is to lock Claude Code down with an enforced rule for every guideline we have. More hard rules means better results, surely?**

Usually the opposite approach serves you better: most of the time, you want Claude to decide. Almost every guideline has exceptions, and a rule written in advance can't see the situation it will meet. With the actual code in front of it, Claude is usually better placed to judge whether a guideline fits.

So leave ordinary guidelines in your prompt or `CLAUDE.md`, where Claude reads them and applies judgment. Reserve deterministic controls, such as hooks, deny rules and managed settings that Claude Code applies itself, for the rules you don't want left to Claude's judgment.